"Stock covers about 3 weeks. Next, I'll check the supplier." is the kind of remark that `claude-opus-5-6` can put before a tool call when it runs with adaptive thinking on the Claude API. In Anthropic's inventory tutorial, that illustrated line prints from a text block. Such a note can also show up as thinking instead, and that happens when the note is a progress update.